Event direction in Claude Managed Agents (beta) runs both ways between the application and the session.

- **Sent by the application:** `user.*` events, which start a session and steer it as it progresses, and `system.message` events, which append system-level context.
- **Received by the application:** session events, span events and agent events, which report the state of the session and the progress of the agent.

A `user.message` is an example of the first group, while `agent.message` and `session.status_idle` belong to the second.